SEP-2243, titled HTTP Header Standardization for Streamable HTTP Transport, is a Model Context Protocol (MCP) proposal created on 2026-02-04 that has Final status. It mirrors key fields of the JSON-RPC payload into HTTP headers, and it limits how far those headers can be believed: intermediaries and servers MUST NOT treat header values as trusted input for security-sensitive decisions. The reason is their origin. The values come from tool call arguments, and an LLM or a malicious client may influence those arguments. The proposal is preserved as a historical record of the accepted design, so the current MCP specification holds the authoritative requirements.